**Design briefing: why tres-data-collection-commit v1 does not wait**

*Subject.* The tres-data-collection-commit skill, in the TRES Finance plugin for Claude Code (anthropics/claude-plugins-community on GitHub), starts a Tres Finance "Commit", the job that fetches on-chain data for onboarded wallets. The `triggerCommit` mutation enqueues that job without blocking on it. Balance validation, handled by a separate skill called `tres-asset-balance-validation`, is the onboarding step that follows.

*What version 1 does.* It ends once the commit has been triggered and reported, without staying to see collection finish. The skill's own text calls this intentional and gives two linked reasons: a full-data commit, which gathers transaction history as well as balances, can take a long time, and "polling synchronously inside chat is painful at the long end."

*What is proposed but not built.* The skill describes an optional waiting mode as a future enhancement, explicitly not implemented in v1. Under it, the skill would poll `internalAccount.status` and treat the commit as complete when two conditions held:

- each wallet targeted by the commit had returned to `READY`;
- `lastSyncedAt` was newer than the time the commit was triggered.

The user would then be told that running the balance validation skill was safe.

*The matching piece.* Waiting is only one side of the proposal. The skill names a companion guard as "the other half of that story". That guard would live inside `tres-asset-balance-validation` rather than in the commit skill, and while a commit was still in progress it would either refuse to run or issue a warning.